Two jobs that come up when building AI agents on AWS are hooking tools up to an agent and orchestrating more than one agent. One plugin in the Claude plugin marketplace lists skills for both, in the words "connecting tools via Gateway and MCP, multi-agent and A2A orchestration". Gateway and MCP apply to the tool side, while multi-agent and A2A describe the orchestration side. The plugin that offers these skills is AWS Agents.